**Q: A customer asked for pricing at 100, 500 and 1,000 pieces. Why doesn't the claude-for-manufacturing intake form just store one representative quantity?**

One number would erase what the quote has to compute. In the plugin's intake form contract, a line item's `quantities` is a required list of objects, each with `qty` and `uom`:

```yaml
quantities:
  - qty: 100
    uom: each
  - qty: 500
    uom: each
  - qty: 1000
    uom: each
```

A quantity given as a range or with price breaks keeps its structure and is never averaged. The contract's reasoning is that setup cost amortizes across quantity, which makes quantity breaks the whole reason unit price drops with volume. Averaging them destroys the thing that `quote-build`, the skill that consumes the form, exists to compute.